A status-tracker prompt for Claude in Claude.ai asks Claude to pull information from connected tools and consolidate it, and the key to writing one is being specific about what to track and where to look. An example for a project called Project Hermes names each location precisely:

```
Pull information from:
• Gmail (past 2 weeks, search "Project Hermes")
• Slack #hermes-sprint channel
• Google Drive "Project Hermes" folder
• Recent calendar meetings
```